The events list and the SSE (Server-Sent Events) stream of a Claude Managed Agents (beta) session cover different spans of time. The list, `GET /v1/sessions/{id}/events`, is paginated and provides the full event history. The stream, `GET /v1/sessions/{id}/events/stream`, supplies live events starting from the moment of connection and nothing earlier. In Python the history is fetched like this:

```python
history = client.beta.sessions.events.list(
    session_id=session_id,
)
```